**Amendment 7: extending the None→null rule**

Amendment 7 of the run1-toml difference report, in Anthropic's code-migration-kit-with-claude-code repository, proposed extending the rulebook's None→null row. In the TypeScript port of toml 0.10.2's encoder, a `null` that reaches `dump_value` or `dump_inline_table` renders different text from Python:

```
TypeScript: k = "null"
Python:     k = "None"
```

The amendment would declare this divergence accepted and parity-normalized, so that comparison against the original would not count it as an error. It would also require that null entries inside inline tables be emitted and never skipped.